**Q: What's `linear_route_sig`?**

It is the signature that the Linear × Claude Managed Agents bridge quickstart (`managed-agents/linear` in anthropics/claude-quickstarts) uses to prove a Claude session was started by the bridge. At kickoff, `src/agent.ts` stores it in the session's metadata. The value is an HMAC, a keyed hash, over the Claude session ID, the Linear session ID and the organization ID. Its key is a secret derived from `LINEAR_CLIENT_SECRET`, which never leaves the bridge. When Anthropic's idle webhook arrives, `src/managed-agents-webhook.ts` recomputes the HMAC and compares it in constant time before posting anything to Linear.